A failed turn doesn't always end a Claude Managed Agents (beta) session's progress. Workflow runs, the background executions of programs that the agent wrote to run many agents, might keep going after the failure. An unread result matters too: when a run has ended and the agent hasn't seen its result, the server begins a new turn by itself, so the status flips back to `running` and the following idle is the one to wait for. The idle that reports such a failure, from spent retries or an unretryable error such as a billing failure, has the stop reason `retries_exhausted`.